**Worked Example: Equipping an Order-Confirmation Agent with Bird**

Suppose a developer is building an agent with Claude that confirms customer orders. Order confirmation is one of the cases Bird cites for its Claude marketplace plugin, alongside verifying sign-ups, chasing invoices, answering inboxes and placing calls. Bird's argument is that every AI agent at some point has to reach a human.

**Testing email.** After connecting, the developer tries Bird's recommended first request: "Send me a test email and tell me the moment it's delivered." Next comes the prompt Bird suggests for agent builders: "Claim yourself an email address and reply to whatever arrives."

**Adding texts and calls.** The developer then asks for a phone number. Bird says Claude can handle this in conversation: buy the number, get it verified for texting and register the 10DLC campaign behind it. For voice, Bird says Claude can set up a SIP trunk, on which calls are placed, and prove the caller ID by making a real verification call.

**Recording customers.** The plugin's contact tools include `contacts_create` and `contacts_batch`. For contact properties there are `contact_properties_create`, `contact_properties_get`, `contact_properties_list`, `contact_properties_update`, `contact_properties_archive` and `contact_properties_unarchive`.

**Grouping them.** Audience tools in the Bird plugin include `audiences_create`, `audiences_get`, `audiences_list`, `audiences_update` and `audiences_delete`. For the contacts within an audience, the plugin lists `audiences_add_contacts`, `audiences_list_contacts`, `audiences_remove_contact` and `audiences_remove_contacts`.